After an hour of back-and-forth with Claude on a grant budget, a nonprofit coordinator finally has a process she likes. She types "turn this into a skill", hoping she won't need to describe everything again. A skill is a reusable set of instructions for Claude.

The `skill-creator` skill, in the skill-creator plugin of anthropics/claude-plugins-official, covers this case in its "Capture Intent" step. When the current conversation already contains the workflow to capture, Claude is told to extract answers from the conversation history first. It looks for the tools used, the sequence of steps, the corrections the user made, and the input/output formats it observed. The history may not cover everything, so the coordinator may need to fill the gaps. She should also confirm what Claude extracted before it proceeds to the next step.